**Q: Claude Code collapses tool output, and sometimes I need the whole thing. Some lines react when I click them and some don't. What's the rule?**

In fullscreen rendering, a research preview of the Claude Code CLI, clicking a collapsed tool result expands it to the full output, with the tool call and its result opening together. A second click collapses it. Only messages that have more to show are clickable, which explains the lines that ignore you.

Two other things expand on click. One is the output of a `!` shell command, either an older truncated result or the live progress row while the command runs (v2.1.257 or later). The other is a dim `Message from @<sender>` line when the sender is a teammate or another agent running in your session.